Tomasz writes firmware and has spent months getting his compilers and build scripts working on his workstation. Before trying Claude Code, he wonders whether he must upload the project somewhere or rebuild that setup on another machine.

He doesn't have to do either. Claude Code's default execution environment, the machine where Claude edits files and runs commands, is called Local. In the Local environment, code runs on Tomasz's own machine, with full access to his files, his tools, and his environment. He opens a terminal in the project directory and starts it:

```
claude
```

From there, the build scripts and compilers he already uses are the ones Claude runs. The other environments (Cloud, SSH, and Remote Control) exist for cases such as offloading tasks, working on a remote machine, or steering from a browser.